A logistics company runs an hourly job that copies administrative events from its Claude organization into a data warehouse. Each run re-downloads the whole day and throws away what it already has, and the developer wants the job to resume where it stopped.

Cursor-driven incremental reads on the Compliance API Activity Feed (`GET /v1/compliance/activities`) fit this job. A cursor is an opaque string that marks a position in the feed. The job pages until `has_more` is `false`, saves `first_id` from that final response, and sends it unchanged as `before_id` on the next run. The feed then returns activities newer than the saved position.

Backfilling older history uses the other pair: persist `last_id` and pass it as `after_id`. Either way, the job needs a durable place to keep the cursor between runs, and a key with the `read:compliance_activities` scope.